At the end of each nightly run, a vineyard harvest-report generator "cleans up" by revoking the short-lived credential it just used, expecting to fetch another tomorrow. The next night, renewal fails for every winery.

In Claude Platform OAuth (beta), sending an access token or a refresh token as the `token` parameter to `https://auth.claude.com/v1/oauth/revoke` ends the connection that the token belongs to, along with all of that connection's tokens. The cleanup step was unlinking the wineries. It should be removed, since an access token expires within 1 hour anyway, and `token` kept for real disconnections.

One case behaves differently. If the connection was approved with the deprecated `org:billing_attribution` scope, revoking its access token ends only that token. Ending such a connection takes `connection_id` (an `ocon_` ID) or `user_profile_id` (a `uprof_` ID).